**Code review: web tool definitions for a research assistant**

The change under review defines two tools for the Claude API's beta Messages endpoint (`POST /v1/messages`):

```json
[
  {
    "type": "web_fetch_20260209",
    "name": "web_fetch",
    "use_cache": false,
    "response_inclusion": "excluded"
  },
  {
    "type": "web_search_20260318",
    "name": "web_search",
    "response_inclusion": "excluded"
  }
]
```

**Comment 1: two fields do not belong to this fetch version.** `web_fetch_20260209` defines neither `use_cache` nor `response_inclusion`. What it does accept is `allowed_callers`, `allowed_domains`, `blocked_domains`, `cache_control`, `citations`, `defer_loading`, `max_content_tokens`, `max_uses`, `strict` and `url_sources`. The `response_inclusion` field, valued `"full"` or `"excluded"`, is found only on `web_fetch_20260318` and `web_search_20260318`. Please change the fetch `type` to `web_fetch_20260318`, which takes both fields.

**Comment 2: `use_cache: false` needs a reason.** That value bypasses the cache and fetches fresh content. It is reserved for cases where the user explicitly requests fresh content or the page is a rapidly-changing one. This assistant mostly reads stable reference pages, so set it per request when one of those conditions holds.

**Comment 3: `"excluded"` on the search tool is valid but narrower than the change description claims.** The description says search results will never appear in responses. On `web_search_20260318`, `"excluded"` removes the nested `server_tool_use` and result block pair only when a completed `code_execution` call in the same turn consumed the result. Direct calls, and code execution calls that paused before completing, always return results in full so they can be sent back next turn. The default, `"full"`, returns complete content. Keep the handling for full results.